Aleksander has Claude Code converting a few hundred test files to a new framework, and the terminal window has been tied up for an hour. He leaves it open in a corner of his screen, afraid to touch it.

A background session solves this. In Claude Code, a background session is a session that keeps running without a terminal attached, so he can leave it and come back later.

For the job already underway, he sends the current session to the background from inside it:

```text
/background
```

Next time, he can start the long job as a background session from the beginning:

```bash
claude --bg
```

Either way, the conversion continues without his terminal, and he returns to the session when he is ready to look at the results.